To check availability and book meetings in a Titan business email account, Claude has calendar tools named `getBusySlots`, `getCalendarList` and `insertEvent`. Because creating an event notifies other people, users are advised to review it before giving approval. For contacts the tool is `lookupContacts`, and a tool called `getCurrentTime` is listed as well. These five come with the Titan Email plugin from the Claude marketplace.